**Glossary: Live-Preview Terms in Claude Managed Agents**

Live previews let a client of a Claude Managed Agents session (beta, under `client.beta.sessions` in the Python SDK) show assistant text while the model is still generating it. The terms below appear in client code.

**Buffered event.** The ordinary `agent.message`, emitted after the model request that produced it finishes. It is the authoritative record, and it arrives complete even when part of its preview was dropped.

**`event_start`.** A stream-only announcement carrying the `type` and `id` of an upcoming event. One connection emits it at most once per `event_id`.

**`event_delta`.** A stream-only fragment of text for an announced `agent.message`, addressed by `event_id` and `delta.index`.

**Shedding.** The server's option to stop sending deltas for an event when it is under load. What the client holds at that point is contiguous from the beginning, and no later delta for that event follows.

**Prefix guarantee.** Deltas concatenated in arrival order, keyed by `(event_id, index)`, form a prefix of `content[index].text` in the buffered event. The prefix may be shorter than the whole text, so an accumulated preview must never be treated as final.

**Last-delivery guarantee.** The buffered event is the final thing that a connection delivers for its `id`.

**Accumulate and reconcile.** The client pattern built on both guarantees: create a scratch entry on `event_start`, append on each `event_delta`, then discard the scratch text and render the buffered content. If a turn errors or is interrupted, the buffered event may never arrive, and `span.model_request_end` is the signal to close the preview.

**Never persisted.** The status of `event_start` and `event_delta`. Neither appears in `GET /v1/sessions/{id}/events` or in any thread's event history, and a missed delta cannot be re-requested.